Claude can start running in a Slack workspace before a monthly spend limit for Claude Tag has been saved, and the place to check that limit is claude.ai, in Settings under Usage. The risk arises with workspaces connected in claude.ai, which hold `enabled = false` up to the point when Claude Tag is launched in them. Clearing that stored `false` from Terraform can switch Claude on ahead of the setup saving its limit. The Anthropic Terraform provider documents this caution for the `anthropic_beta_claude_tag_slack_workspace` resource.